**Q: I keep all my lab work in a Claude project, the new beta kind. I've got Claude Science on, but I can't get an animation there. What am I doing wrong?**

Nothing is wrong with your request. Claude Science animations aren't available in the new version of projects (beta) in Claude. To get one, start a chat outside the project.

In that separate chat, attach data that changes over time or ask Claude to run a simulation, and then ask for the animation. Before you share the chat or the single result, check the animation file, because it includes the data it shows.